**Where is the "async" switch in a Claude tool definition?** I want my `render_video` tool to run in the background on the Messages API, but I can't find a flag for it.

No such flag exists, because async tools are chosen per call. When Claude calls `render_video`, make the call's first `tool_result` block carry `status: "running"`. That value says the call is still going and accepts more results, so you can send the outcome later in another `tool_result` block for the same call. A first result with no `status` is final, whatever its text says.

The tool must be a custom tool that the request defines, and `tools` must include the wait tool (`wait_20261101`). Claude Opus 4.8 and newer models support this without a beta header. Older models return a 400 error.